Enriching Compliance API Activity Feed events with details from the Claude Enterprise Plugins API usually works by direct lookup, because both use identical plugin, version and marketplace IDs. Some lookups need care. A marketplace named in an event, for example one of plugins published by Anthropic, may be missing from the API's list. Installation-setting events (`plugin_installation_preference_updated`) must be matched on `name` together with `marketplace_id`, as they do not identify the plugin by `id`. Scan events (`claude_plugin_security_scan_completed`) carry `plugin_version`, a value that is no version ID and has no counterpart on a plugin version.